`thinking-token-count-2026-05-13` and `thinking-display-updates-2026-08-18` are two `anthropic-beta` header values that Claude Desktop on 3P can send to an LLM gateway or provider. They can appear in Claude Desktop 20.24353.0 or later. The sessions concerned are those that send `per-turn-control-2026-07-01`: sessions on newer models such as Claude Sonnet 5.5, where `toolSearchEnabled` is not set to `false`.